**Q: Did the `experimental-ext-*` MCP repos get reorganized too? And what happens if just one extension in a shared repo wants to advance?**

They were left as they were. SEP-3392, the Model Context Protocol's Extension Lifecycle proposal created 2026-09-25, classified four repositories as Experimental and made no change to them: `experimental-ext-interceptors`, `experimental-ext-variants`, `experimental-ext-triggers-events` and `experimental-ext-tool-annotations`. Experimental is the first of the lifecycle's stages, and extensions there may make breaking changes.

Some of these repositories host several Experimental extensions, and `experimental-ext-tool-annotations` is one example. If one extension in such a repository requests Beta, the next stage, that extension moves out to an `ext-<area>` repository. Its neighbors remain in the `experimental-ext-` repository.